**Q: How can I tell I'm in the right organization before connecting EFS storage? We access Claude through Claude Models on Google Cloud (Anthropic managed).**

The **Connect storage** dialog shows you. On Claude Models on Google Cloud (Anthropic managed), the dialog for Enterprise Frontier Safeguards (EFS, in beta) customer-owned storage does two things in the correct organization: it skips the provider question, and it fills in the number of the project whose organization will use the bucket.

Any other behavior, such as a provider choice or a different project number, means you are in the wrong organization. Open the Claude Console from the intended project, go to the Data retention page, select **Organization**, and click **Connect storage** again. Check the number before clicking **Continue**, because changing it later requires deleting the storage destination and reconnecting.